**What a fallback credit token is tied to, by platform**

The binding of a fallback credit token (beta) from a refused Claude request depends on where it was issued. Binding to an organization and workspace applies on the Claude API and likewise on Microsoft Foundry. Two platforms tie the token to the caller identity instead, accept nothing but the unchanged request for redemption, and issue tokens that no other platform will redeem. They are Claude Models on Google Cloud (Google managed) and Amazon Bedrock.